**Two limits of 200 per session in Claude Code**

Two hundred is the default for both runaway-loop limits introduced in Claude Code 2.1.212. One caps how many subagents a session can spawn, guarding against delegation loops, and `/clear` resets its budget. The other limits WebSearch tool calls across the whole session, guarding against search loops. The values are changed with these variables, subagents first and searches second:

```
CLAUDE_CODE_MAX_SUBAGENTS_PER_SESSION
CLAUDE_CODE_MAX_WEB_SEARCHES_PER_SESSION
```